An annotation artifact is present in an eval when surface features of the cases, such as question length, keywords or option order, are enough for a trivial baseline to score well without solving the task. To look for one in an eval of a Claude application, score a no-op baseline or a majority-class baseline (one that always picks the most common label). A result well above chance means that the eval is partly measuring the artifact.